**Q: How will employees log in once Claude Desktop runs on our cloud provider? I need to write the announcement email.**

The flow in Claude Desktop on 3P (Claude Desktop on a third-party provider) depends on your setup.

With per-user sign-in, users sign in inside the app through AWS IAM Identity Center, Google or Workforce Identity, or Microsoft Entra ID. With the Enterprise Admin Console, they sign in with their work email, restart, and then sign in to the provider.

In the email, describe the flow that applies to your organization. Tell people to expect a new sign-in screen and to expect to sign in again occasionally.